Support operations analyst Amara wants recorded customer calls to show which issues make people angry and which calls get escalated, rather than ending as piles of raw text.

The `scribe` skill in the partner-built Zoom plugin for Claude calls this a customer support voice-to-insights pipeline. Call recordings are ingested from storage or exported meeting assets, then transcribed with `scribe`, the skill for Zoom Scribe transcription. The transcript is stored with speaker and timing metadata, and downstream analytics run afterward.

A guardrail divides the work: `scribe` stays focused on transcription. Sentiment analysis, keyword detection, escalation logic and QA scoring run in the developer's own downstream services after the transcript is generated. Amara's team therefore has to build the sentiment and escalation steps in its own pipeline, working from the stored transcripts.